Written copyright infringement claims to Anthropic must include two descriptions and the claimant's contact information. The first description covers the copyrighted work that the claimant alleges has been infringed. The second covers where on the platform the allegedly infringing material is located. Contact information means details such as an address, a telephone number and an e-mail address. These are three of the six items required in a claim about a Claude user.